**Allow all trusted apps to install** (the `ApplicationManagement/AllowAllTrustedApps` policy) is the Windows setting to check before deploying the Claude Desktop `.msix` package for Claude for Government. Windows policy has to let trusted app packages install from outside the Microsoft Store, so if the organization's security baseline configures this policy, it should be set to enabled. Windows Developer Mode is not required for the installation.